**How to Import an Agent That Uses MCP Tools into Terraform**

These steps bring an existing Claude Managed Agents agent under the Anthropic Terraform provider, which is in public beta. The resource type is `anthropic_beta_agent`.

1. Run `terraform init` on a configuration that uses the provider address `anthropics/anthropic`, the only official one.

2. Write an `anthropic_beta_agent` resource block for the agent. The resource requires `model` and `name`.

3. List the agent's MCP servers in `mcp_servers`, and add an `mcp_toolset` entry to `tools` for each one. Such an entry configures the tools of a single server through three optional attributes: `mcp_server_name` names the server, `default_config` sets defaults for all of its tools, and `configs` lists overrides for individual tools. The server name below is illustrative.

```terraform
tools = [{
  mcp_toolset = {
    mcp_server_name = "docs"
    default_config  = { enabled = true }
  }
}]
```

4. Import the agent with the `terraform import` command, passing the resource address and the agent ID:

```shell
terraform import anthropic_beta_agent.example_beta_agent '<agent_id>'
```

5. Take care with later changes to `default_config.enabled`. This Boolean controls whether the server's tools are on by default, and its default is true when it is not specified. Deleting the attribute from the configuration leaves the current value in place. Editing the list entry or moving it, however, can reset that value.

The resource's `deletion_protection` attribute defaults to `true`, so Terraform refuses to destroy or replace the agent until it is set to `false` and that change is applied first.